Three situations can stand between a Claude Platform on AWS company and the terms for Enterprise Frontier Safeguards, a beta limited to eligible organizations. A company that still has to apply sees **Apply** on the feature's card in the Verification Portal. One that has applied sees **View**, and it either waits for Anthropic's decision or, when the application's page offers the button, reaches the terms by clicking **Finish setup**. Your Anthropic account team or support handles cases these don't explain.